How long should each part of a high school biology class take? An instructional coach reviewing a colleague's plan wants numbers to compare against. The science guidance in Anthropic's `k12-lesson-plan-creation` skill, one of the skills included with Claude for Teachers, gives these times for grades 9–12:

- Launch Phenomenon: 5–10 minutes
- Investigation: 20–25 minutes
- Scientific Argumentation: 15 minutes
- Explanation/Modeling: 15 minutes
- Science-Society Connection: 5 minutes
- Formative Check: no stated time

Investigation is the longest phase. The closing Formative Check, in which students revisit their opening quick-write, is the only phase without a minute count. The skill also says that overall timing and the timing of each section must be realistic and that the lesson should not be overloaded, so the coach can raise that standard with her colleague too.